How big is the difference, what range of true effects is plausible, and what does it mean in revenue, users or other business terms? These three questions correspond to effect size, confidence interval and business impact. Because a difference can be statistically significant yet practically meaningless, the statistical-analysis skill in the Data Analyst plugin (anthropics/knowledge-work-plugins) instructs Claude to include all three every time it presents a test result.